`ca.crt` is the certificate authority (CA) certificate you fingerprint for a Claude Enterprise MCP tunnel on release 3.0.0 or later, and its location varies by install:

* **Helm:** the `ca.crt` key of the `mcp-tunnel` Kubernetes secret (use your install name if it differs).
* **Docker Compose:** `data/ca.crt` in the deployment directory, on the first host if you added hosts.
* **Your own server certificate, on any deployment:** the `ca.crt` of the CA that signed the install's deployed `tls.crt`, which might not be your newest CA.

On earlier releases, ask your Anthropic account team for the fingerprint, and revoke no certificate until then.